A part family that consistently comes in 30% over standard costs the plant money with every win, yet the standard figure, being only the planned cost, never reveals it. The number that tells whether the previous job of the same kind was profitable is the actual cost on its closed work order. That illustration appears in the bid/no-bid reference of the Claude for Manufacturing `customer-inquiry-intake` skill, which by deliberate choice bases its bid scoring on actual cost and not on standard cost.